**Worked example: ordering the tickets for a Ruby service on Claude Models on Google Cloud (Anthropic managed)**

A team building a product-description generator in Ruby has chosen Claude Models on Google Cloud (Anthropic managed), the offering in which Anthropic operates the Claude API for a Google Cloud project. The lead writes three tickets and must decide their order.

**Ticket 1: set up the account.** For this offering, account setup comes first and the first request comes after it. The team starts from the option labeled **Anthropic managed** in the Google Cloud console. The management console is the Claude Console at `platform.claude.com`, which is opened from the Google Cloud console.

**Ticket 2: decide who gets which role.** IAM, Google Cloud's system for granting access, controls this offering through three roles:

```
roles/claude.admin
roles/claude.user
roles/claude.viewer
```

The lead does not guess what each role allows from its name. The ticket points to the reference titled "IAM permissions for Claude Models on Google Cloud (Anthropic managed)", which is where permissions, roles and audit log types are looked up: https://platform.claude.com/docs/en/api/claude-models-on-google-cloud-anthropic-managed-iam-permissions. One engineer already holds Agent Platform IAM roles on the project. Those belong to the other offering, Claude Models on Google Cloud (Google managed), and access to each offering is granted separately.

**Ticket 3: send the first request.** With the account in place, the service uses the Ruby SDK client `Anthropic::GoogleCloudClient` and Google Cloud credentials, which can be Application Default Credentials. To confirm that the call reached the intended offering, the engineer checks that the host is `claude.googleapis.com` and that the URL ends in a Claude API path such as `.../invoke/v1/messages`.